# Who is allowed to submit a plugin

Sofia, a hobbyist developer on Claude's Pro plan, has built a recipe-planning plugin and is searching for a partner application form she assumes comes first. Her friend Liam, a member of a Team plan at work, wants to publish his company's plugin too.

No partner program application is needed to submit a plugin to Anthropic's directory. Anyone on a paid Claude plan can submit, so Sofia goes straight to the developer portal at https://claude.ai/directory/manage.

Liam's case differs: on Team and Enterprise plans, an Owner submits the plugin, so he prepares it and asks an Owner to send it in. Both should first run `claude plugin validate` on the plugin folder in Claude Code and select **Validate** in the portal.